**Labeling the Claude Code status line with the model in use**

The bracketed model name at the start of Claude Code's cost-tracking and multi-line status line examples identifies which model the session is using. A status line is the bar at the bottom of Claude Code filled by a script's output, and the script receives session data as JSON on stdin. The brackets are added by the script, and the name inside them comes from `model.display_name`. Python accesses it as nested keys:

```python
import json, sys

data = json.load(sys.stdin)
model = data['model']['display_name']
print(f"[{model}]")
```

Node.js scripts reach the same value as `data.model.display_name`.